**How Claude sees an interface that it is asked to operate**

To interpret a computer's interface and act on it, Claude works from images captured from the display. These screenshots are collected once a user gives a prompt, and they are what Claude relies on to understand the screen and interact with it. The feature that collects them is computer use, which is in beta, is currently limited to commercial customers using the Anthropic API, and has to be built and enabled by a developer.